**Wall-clock duration is a measurement**

Wall-clock duration, in the planning of an eval hill-climb for a Claude-powered app, means the real elapsed time of one pass over the eval cases. It is obtained by timing an actual run from start to finish and then scaling that result to the planned work. An estimated duration is not acceptable for this item. The measurement accompanies the token-based price of a pass when the total loop cost is worked out for the user.